**Keys that need no restart in Claude Desktop 20.24353.0 or later**

`organizationInstructions`, `defaultModel`, `disabledBuiltinTools`, `isLocalDevMcpEnabled`, `isDesktopExtensionEnabled`, and `isDesktopExtensionSignatureRequired` can change in a bootstrap server's per-user configuration response without a restart in Claude Desktop 20.24353.0 or later. So can `sshHostAllowlist` (unless the key is removed or the list emptied), the sensitivity labels of the local Microsoft 365 connector, and managed MCP servers in many cases. All of this holds unless the response also changes a setting that needs a restart. Turning off local MCP servers or extensions while a Code session has work running still makes the app ask for one.